`activity_types[]=compliance_api_accessed` narrows an Activity Feed query to activities that record access to the Claude Compliance API:

```
GET /v1/compliance/activities?activity_types[]=compliance_api_accessed
```

Isolating one compromised key is then done in your client. Keep an activity only when its `actor.type` is `api_actor` and its `actor.api_key_id` equals the ID of that key. The list you end up with can be incomplete, as some Compliance API calls produce no activity at all.